A law firm tracks Claude work under a tag key called `matter_id`, and its billing developer wants one cost figure per matter, whether the work happened in a claude.ai project, a standalone chat, or a Claude Code or Cowork session.

The Usage and Cost Analytics API has a grouping for this. Grouping by `tags.claude_apps[cost_code]` yields the cost for each `cost_code` value across projects, chats, and sessions. Only the part in brackets is the organization's own: `cost_code` gives way to the firm's key, while `claude_apps` stays exactly as written. In the Python SDK, the argument to `client.beta.organization.analytics.cost.list` becomes:

```python
group_by=["tags.claude_apps[matter_id]"]
```

The substitution applies wherever `cost_code` would appear in the request or in the code that reads it. This grouping belongs to the beta reports with chat and session tags, open to eligible Claude Enterprise organizations.